**What happens after a typo in a Claude Code subcommand**

Misspelling a subcommand at the Claude Code command line doesn't open a session. Claude Code names the closest matching subcommand and exits, leaving the user to retype the command. Transposing two letters of `update` shows the effect: entering `claude udpate` results in the output `Did you mean claude update?`.